**How to run the plan mode play in Claude Code**

These steps follow Claude Academy's AI-native SDLC playbook. Plan mode is the Claude Code mode in which Claude reads the codebase and writes a plan without changing anything.

Before starting, confirm that Claude Code has access to the repository. Have the intent artifact (`intent.md` or `spec.md`) ready if one exists. A `CLAUDE.md` file is helpful too.

1. Open the Claude Code session in plan mode.
2. Hand Claude `intent.md` and `spec.md`. Request an implementation plan that names three things: the files that change, the order of the work, and the tests that prove it.
3. Question the draft. Ask what the change could break, which step carries the most risk, and which other options Claude chose not to take.
4. Keep iterating until an engineer who never saw the conversation could implement the change from the plan alone.
5. Commit the approved version as `plan.md`. It becomes part of the audit trail, and the PR (pull request) review play in the Deploy stage (Stage 5) checks the eventual diff against it.
6. Accept the plan and let Claude implement it. When the plan is solid, implementation is often a single pass.
7. If the implementation departs from the plan, change `plan.md` in the same commit as the code. Consider using a hook to enforce synchronization between the two.